**Valid roles for `anthropic_workspace_member`? Need to give someone billing.**

Billing is not an option here. The `workspace_role` argument of `anthropic_workspace_member` in the Anthropic Terraform provider (public beta) cannot be `workspace_billing`. This required string sets the role of the new Workspace Member, and four values are available:

- `"workspace_admin"`
- `"workspace_developer"`
- `"workspace_restricted_developer"`
- `"workspace_user"`

A membership with the developer role, for instance, looks like this:

```terraform
resource "anthropic_workspace_member" "example_workspace_member" {
  workspace_id   = anthropic_workspace.example_workspace.id
  user_id        = "user_01WxYzAbCdEfGhJkMnPqRsTu"
  workspace_role = "workspace_developer"
}
```